A reporting job at a freight-quote service gets refused by an S3 bucket even though its IAM policy grants the right actions. The job runs under a role called `anthropic-efs-reports`, named so that it would sort beside related roles.

The name is the cause. An Enterprise Frontier Safeguards (EFS) customer-held bucket on Claude Platform has a bucket policy that refuses every IAM role whose name starts with `anthropic-efs-`. One group is exempt: roles in the bucket's own AWS account that have no path and whose names begin with `anthropic-efs-`, the setup's 20-character digest and a hyphen. That digest derives from the organization ID, user profile ID and bucket name.

The developer uses a role named something like `freight-reports`. Any role of the company's that needs the bucket, including the one running Terraform, keeps `anthropic-efs-` out of both its name and its path.